A volunteer who answers questions in a developer forum sees the same confused posts about Model Context Protocol (MCP) sign-in every week. When she hears of a third way for clients to register, her reaction is that it will only add confusion.

SEP-991, the MCP proposal created 2025-07-07, shares that worry about OAuth Client ID Metadata Documents, which let a client use an HTTPS URL to a JSON file as its ID. MCP authorization is already hard to implement fully, and another branch could fragment it, leaving fewer developers who follow the specification successfully.

The proposal aims to offset this for authorization server and resource server developers in two ways: a clearer mechanism for trusting redirect URIs, and less operational overhead. It depends on that simplicity being clearly better for most people so that adoption concentrates on it, and it says outright that it should not be adopted otherwise.